After the morning run finishes, an operations director scrolls through the conversation expecting to see the whole dashboard laid out there. She sees a link instead and asks whether the run was cut short.

That link is the intended result in the Claude for Manufacturing plugin. Its two live dashboards, Operations and the Quality Register, are published to the user's own Claude artifact store and updated in place. The plugin's house style, `shared/artifact-style.md`, says that a published dashboard is not also pasted into the conversation; the run reports its URL.

The rule belongs to a broader instruction in the style's "What not to do" list: "Do not deliver the page twice." Pasting a dashboard that has already been published would be a second delivery of the same content. The director opens the reported URL to read the dashboard.